**What a move from Claude Fable 5 does to token prices**

A workload that pays $10 USD per million input tokens and $50 USD per million output tokens on Claude Fable 5 pays $8 USD and $40 USD for the same quantities on Claude Fable 5.2. Prompt cache reads fall the furthest in proportion: a million cached tokens cost $1 USD to read on Claude Fable 5 and $0.20 USD on Claude Fable 5.2, one fifth as much. Cache read prices differ by model, so these figures describe these two models.